**When the allowlist error names a model you did not type**

A developer runs `claude --model data-claude-opus-4-8` through Claude apps gateway, the session fails, and the error refers to Claude Code's default model instead of the requested id. This happens to someone in both the `team-platform` and `team-data` groups, with no group for the pair, who was handed the `team-platform` policy alone since the gateway applies the first match by default. The text of that error is `is not in your role's availableModels allowlist`.